Teams that want a workspace for Claude, with more usage for each member and tools for handling users and billing, are the audience for the plan Anthropic introduced on May 1, 2024. At the time, Anthropic claimed that for teams across industries, this was the best way to use the Claude 3 model family, which it called next-generation. The plan is the Claude Team plan.